Hannah maintains a career-coaching site built on Next.js and is unsure which parts of a custom video feature belong on the server and which belong in the browser. For apps using Next.js or Vue/Nuxt, the Zoom plugin's video-sdk/web skill points to its framework-integrations guide, `examples/framework-integrations.md`.

That guide covers three topics for the Zoom Video SDK: SSR (server-side rendering) considerations, server-side JWT generation patterns, and client-side-only use of the SDK. The JWT is the server-side generated signature that the skill lists as a prerequisite. Hannah therefore generates the token on the server and uses the SDK only on the client. The skill also lists official sample repositories for these frameworks, videosdk-nextjs-quickstart and videosdk-vue-nuxt-quickstart.